**Q: I'm new to Common Room and might not be set up as anyone's manager there. If the manager-report skill finds no team under me, does it just use the team I belong to?**

Not automatically. The manager-report skill in the partner-built Common Room plugin finds managed teams by listing objectType `Persona` (the object that represents teams) filtered on the `managedBy` field with the caller's id. When that lookup returns nothing, the caller manages no team in Common Room. The caller's own record, objectType `Me`, also carries a `personas` value. The skill lets Claude fall back to the team in `Me.personas` only if the user says that team is theirs. Otherwise Claude is told to ask which team to report on.